**Which flight-related tools does the Tineo plugin expose to Claude? I want exact names.**

The Tineo plugin, which connects the Tineo travel-planning service to Claude, lists these flight tools among its tools (the named operations it makes available to Claude):

- `flight_booking_link`
- `flight_quickadd`
- `flight_quickadd_lookup`
- `flight_route_lookup`
- `flight_status_for_segment`
- `get_flight_airport_conditions`
- `get_flight_change_history`

Five of the seven names start with `flight_` and two start with `get_flight_`. Although one name contains the word "booking", changes made through the plugin update your Tineo itinerary and do not book, cancel or change reservations with travel providers or charge your card. A Tineo account is required.